**Q: My async hook script logs a few progress lines and then prints JSON for Claude. How should I format stdout so Claude Code picks up the response?**

You have two safe layouts for an async hook, which is a command hook configured with `"async": true`. Either print the JSON response alone on stdout, or, if the script also prints other text like your progress lines, put the response on one line of its own. A compact `jq` call produces such output:

```bash
jq -nc --arg msg "$MSG" '{hookSpecificOutput: {hookEventName: "PostToolUse", additionalContext: $msg}}'
```

Version matters if you pretty-print. A response that spans several lines requires Claude Code v2.1.295 or later, so keep it on a single line on earlier versions.